An animal shelter's intake bot forces a tool call on certain turns, and its code assumes that the call will be one of the shelter's own record-keeping tools. The developer has just added background handling for a slow photo-matching search against lost-pet listings and wants to know whether the assumption still holds.

It doesn't. Async tools on the Claude API use the wait tool (type `wait_20261101`, name `wait`), which lets Claude wait for a slow result, and it counts as one of the request's tools. Where forced tool use is allowed, a `tool_choice` of `any` can therefore select `wait` just as it can select a record-keeping tool. A `tool_choice` of `tool` can name `wait` directly.

The bot's loop must be ready to answer a `wait` call on those forced turns with an ordinary `tool_result`. All of this applies on models that support async tools.